Two of the 25 required charts in an initiating-coverage report are built on external market data, not on the company research, financial model or valuation. Share price history from Yahoo Finance, Bloomberg or Alpha Vantage produces chart_01, Stock Price Performance. Past valuation ratios, specifically price-to-earnings (P/E) and enterprise value to EBITDA (EV/EBITDA), come from Yahoo Finance or Bloomberg and produce chart_34, Historical Valuation Multiples. These providers are listed in Task 4 of the initiating-coverage skill in the `anthropics/financial-services` repository.